**Q: I always quit and relaunch Claude Code after editing a settings file, because otherwise the change gets ignored. That's necessary, right?**

It hasn't been necessary since Claude Code 1.0.90. That version made settings file changes take effect immediately, with no restart required.

If an edit seems to do nothing, two later releases added checks that may help. In 1.0.97, the `/doctor` command began validating permission rule syntax and suggesting corrections, so it is the place to check a rule you suspect is malformed. In 1.0.111, the `/model` command began validating the model names you provide to it.